**Q: Last round's scores make the next edit to my Claude app painfully obvious. Spawning a subagent to reread traces feels wasteful. Is it mandatory?**

Skip it. When hill-climbing a Claude-powered app against an eval, the analyzer subagent (which reads train transcripts and proposes a change) is for rounds where the next step is unclear. Two situations make it unnecessary: the previous round's result points straight at a change, as in your case, or the user has named a specific fix. Either way, write `vN/change.md`, the round's change note, directly, then apply, run and record as usual. Skipping the analyzer does not relax isolation: the outer session still does not read transcripts and still chooses from scores.